An accounting team's invoice-sorting agent is meant to work only on the files it is given, yet its developer sees it looking things up online. The cause is in the Claude Managed Agents config, which declares the prebuilt toolset with nothing else:

```yaml
{type: agent_toolset_20260401}
```

Written bare like this, the toolset enables all eight of its tools, and that includes `web_fetch` and `web_search`. Leaving the web tools unmentioned does not disable them. The fix is to name both in the toolset's `configs` list and set each to `enabled: false`:

```yaml
type: agent_toolset_20260401
configs: [{name: web_fetch, enabled: false}, {name: web_search, enabled: false}]
```

Listing both explicitly is the recommended practice, since the config then no longer depends on the API default. The invoice agent keeps `bash`, `read`, `write`, `edit`, `glob` and `grep`.